Wanting a double safety net, the developer of a museum-trivia kiosk named backup Claude models in two places: in the SDK client's setup, and again in a `fallbacks` parameter on each request. Now every call fails at once, and nothing reaches the API.

The client setup is client-side fallback, Claude Platform's beta middleware that retries a refused request on listed models. The `fallbacks` request parameter does the same job. Because the two overlap, the SDK raises an error before it sends the request, stating that `fallbacks` isn't supported with the middleware.

One of the two has to go for any given call. The kiosk can delete `fallbacks` from the request and leave retries to the middleware. Alternatively, it can keep `fallbacks` and send those requests from a client that has no middleware.